**Glossary for the final steps of an `anthropic` Python SDK 1.x upgrade**

**`aws_profile`.** Identifies the AWS profile for the Amazon Bedrock clients `AnthropicBedrock` and `AsyncAnthropicBedrock`. Version 1.x newly honours the profile when it looks up a region. It is consulted last, so a region given as an argument or an environment variable takes priority over it.

**Case-insensitive merge.** The way 1.x combines headers: names are compared without regard to upper or lower case, and a later entry replaces an earlier one. Headers that the SDK sets itself get no exemption, so a later custom entry with a matching name in any casing takes their place.

**`omit`.** Removes a header. It follows the same matching rule as the merge, so the casing of the name does not have to equal the casing of the header being removed, and SDK-set headers can be matched too.

**Region resolution order.** The sequence that a 1.x Bedrock client follows to find its region: `aws_region=` first, then `AWS_REGION` / `AWS_DEFAULT_REGION`, then the region configured for the boto3 session / `aws_profile`.

**Remaining hit.** A match that still appears when the searches for 0.x patterns are repeated over the upgraded code, which is part of verifying the upgrade. A remaining hit may stay only with a stated reason. Typical reasons are an `httpx` use that has nothing to do with the SDK, an identifier of the `Raw*` kind, and `output_format=Model` on a helper, as in `client.messages.stream(..., output_format=Order)`.